Inside a team's Git environment, IDE, Slack and ticketing tools, Claude can work directly on code review that draws on that team's own codebase and its conventions. This is the arrangement in CodeRabbit, according to its Claude Marketplace listing. The parts of CodeRabbit that Claude powers are the context engine and the review harness.